**Q: When streaming from the Claude Messages API, I assumed the last event would hand me the finished message. But `message_stop` looks empty. Is my parser dropping data?**

Your parser is fine. The `message_stop` event has nothing except its `type` field:

```json
{"type": "message_stop"}
```

The event that carries a Message object is `message_start`, in its `message` field. Its `stop_reason` is null at that point; `message_start` in a streaming response is the only place where `stop_reason` on the Message is null. The rest reaches you through other events: content comes in the `content_block_start` and `content_block_delta` events, while `message_delta` holds `stop_reason` and a `usage` object with cumulative token counts.